D7, Prevent recurrence, is the seventh of the 8D report's eight disciplines. As drafted by the root-cause-capa skill in Anthropic's Claude for Manufacturing plugin, it holds the system-level change that ensures the class of problem cannot return. Where D5's corrective actions fix the problem at hand, D7 stops the whole class; the skill's examples include incoming hardness verification on a material, a controlled-print process, and a calibration alarm that actually fires.